A project tag's value, in the Claude Enterprise beta, decides where a claude.ai project's usage is counted based on timing. The value is the code, such as `CC-4410`, set under a tag key such as `cost_code`. Usage goes toward whichever value the project held at the moment the usage took place, so assigning a new value later leaves earlier usage under the earlier value.